`user_ids[]` scopes the Compliance API's List remote sessions endpoint (`GET /v1/compliance/apps/sessions/remote`) to specific users. It takes 1 to 10 user IDs per request and matches the user who owns each remote session, that is, each Cowork session running in an Anthropic-managed cloud environment. Because the match is on the owning user, sessions owned by an automated agent are excluded whenever the filter is set.

```http
GET /v1/compliance/apps/sessions/remote?user_ids[]=<user_id>
```